**Q: How do I take a single workspace off a telemetry destination's list in the Claude API?**

Send a DELETE request to the Remove a Telemetry Destination Workspace endpoint:

```
DELETE /v1/organizations/telemetry_destinations/{destination_id}/workspaces/{workspace_id}
```

One call removes one workspace from that destination's workspace list. Put the destination's ID (`tdst_...`) in the first slot and the workspace's ID (`wrkspc_...`) in the second.

Check the destination's list type before you call it. With an `include` list, the workspace's spans stop going to the destination. With an `exclude` list, they start. Two errors can come back: 404 if the workspace isn't on the list, and 400 if the destination's `workspaces.type` is `all`, since that kind of destination has no list to remove from.